The verdict timeout in Inference hooks, a feature available only to Claude Enterprise organizations, limits how long Anthropic waits for your AI security server (the HTTPS service that returns allow or deny verdicts) to finish answering. An administrator picks a value from 1 to 10,000ms; left alone, it is 5,000ms. It governs prompt frames and tool call frames alike. The clock runs across the whole exchange, so opening the connection, the TLS handshake, the request and the response all draw on one budget.